**The `otlp*` keys in Code sessions**

`otlpEndpoint`, `otlpProtocol`, `otlpHeaders` and `otlpResourceAttributes` are Claude Desktop on 3P (third-party) configuration keys that route Claude Code's OpenTelemetry metrics and logs to the organization's own collector. They cover Code sessions, which run the app's embedded Claude Code engine. All four are always-applied keys, so user-level Claude Code settings or a separately deployed `managed-settings.json` cannot override them.